Claude Tag removes any `Authorization` header that Claude sent when Claude's request matches a Bundle credential of type `bearer`, `basic`, `gcp_service_account_key` or `oauth2_jwt_bearer`. The removal happens even when the credential uses some other header. These four types are the ones that the Claude Tag API (beta, Claude Enterprise organizations only) can add, update and delete.